Adding a new customer does not call for a new agent definition just to hold that person's third-party credentials in Claude Managed Agents (beta). Users are handled at the level of the `session` resource, and the product stays at the level of the `agent` resource. The same mechanism keeps it clear on whose behalf the agent acted. What makes this split possible is the vault reference, a per-session parameter pointing at the vault that stores that end user's credentials.